**"Bound to a different conversation" a second time**

"The block is bound to a different conversation" is the Claude API's 400 error for a thinking block whose earlier content changed. Seeing it again after setting `thinking.block_binding.prefix_mismatch_behavior` to `"drop_block"` means the setting never reached the API. Check whether the message still includes the sentence added to requests that lack the beta header:

```text
That setting requires the `thinking-binding-controls-2026-08-01` value in the `anthropic-beta` header.
```

If so, the header was missing on arrival, and a proxy or library might have removed it. A separate error ending `block_binding: Extra inputs are not permitted` points to that same missing header, or to thinking being off.